`bar-prep-questions`, a skill in the Law Student plugin of Anthropic's claude-for-legal repository, directs Claude to tag divergences between state law and the majority rule at the level of the rule tested, inside each question. Its example for a rule with no California divergence is:

`[CA does not diverge on UCC § 2-207 — this answer holds on the CA bar.]`

Blanket subject-level tags are forbidden, since students stop reading a repeated tag and it hides the divergences that matter. The tag is skipped when a question is CA-specific by construction, such as a CA Community Property question on a state-specific essay day.